**I put my lowest-scoring eval cases in train, since those need fixing most. Train improved nicely but test hasn't moved. Why?**

A healthy train gain with a flat test set is the signature of selecting train by low baseline score. In eval hill-climbing on a Claude-powered app, train is what the analyzer reads to propose changes and test is the unread slice. Picking the worst cases causes two problems. The analyzer only ever sees pathological cases, so it tunes the app for the tail. Those cases also regress toward the mean on re-run anyway: cases chosen for scoring low tend to score closer to average next time, even without a real fix. Draw the split at random instead, stratified by `tags[0]`.